Two conditions decide how long idle cleanup, the deletion of `/workspace` files from long-idle sessions, remains off after a rollback of self-hosted Claude Managed Agents:

- **Release 0.17.x or earlier is running.** Hold off until you upgrade again.
- **A backup was recently restored.** Hold off until your usual idle limit, such as 7 days, has passed since the restore.

Either condition alone is enough to keep cleanup off, because in both cases it can delete files that you still need.